An invoice-parsing service shares one request wrapper across every model it calls. Long ago someone put a low `temperature` and a `top_p` value into that wrapper, hoping for steadier field extraction. When a new route to `claude-sonnet-5-5` goes live, each call on it fails with a 400 error while the prompt itself looks fine.

The wrapper is the cause. Claude Sonnet 5.5 returns a 400 error when a request sets `temperature`, `top_p`, or `top_k`. Any one of the three is enough, so deleting `temperature` while leaving `top_p` in place will not clear the failure.

The fix is to make the wrapper omit all three parameters whenever the target is Claude Sonnet 5.5. It is worth searching default configs and shared helpers too, since a leftover `top_k` there produces the same error.